**What a skill is, according to Anthropic's guide**

Anthropic's "The Complete Guide to Building Skills for Claude", published on claude.com, defines a skill as "a set of instructions - packaged as a simple folder - that teaches Claude how to handle specific tasks or workflows." The definition has three parts. The content of a skill is instructions. Its packaging is a simple folder. Its purpose is to teach Claude how a specific task or workflow should be handled.

The guide explains the value of skills by contrast with working without them. In that case, a user re-explains three kinds of things in every conversation: preferences, processes and domain expertise. Skills replace the repetition, and in the guide's words they "let you teach Claude once and benefit every time."

From this definition the guide moves to the work of building. It says that it covers everything a reader needs to know to build effective skills, a range that starts with planning and structure and extends to testing and distribution. Three kinds of builder are named as its audience: someone making a skill for personal use, someone making one for a team, and someone making one for the community. All three are told that they will find practical patterns and real-world examples throughout the text.